The command `gcloud auth application-default print-access-token` supplies the bearer token for reading a Claude OpenTelemetry destination's configuration, state and latest delivery results through a Google Cloud project:

```bash
curl https://claude.googleapis.com/v1/projects/$ANTHROPIC_GOOGLE_CLOUD_PROJECT/locations/global/claudeOrganization/invoke/v1/organizations/telemetry_destinations/$DESTINATION_ID \
    -H 'anthropic-version: 2026-10-21' \
    -H "Authorization: Bearer $(gcloud auth application-default print-access-token)"
```

Here `$DESTINATION_ID` holds the destination's `tdst_...` ID. This request is how the beta Retrieve a Telemetry Destination endpoint is called on Google Cloud (Anthropic managed).